Three Opus models, three Sonnet models and one Haiku model can think between tool calls without a beta when Messages API requests go to Microsoft Foundry (hosted on Azure). The Haiku model is Claude Haiku 5.5. The Sonnet models are Claude Sonnet 5, Claude Sonnet 5.5 and Claude Sonnet 5.6, and the Opus models are Claude Opus 4.8, Claude Opus 5 and Claude Opus 5.5. An agent built on any of them can change course after a tool result, using the feature named interleaved thinking.